**`"enabled"` and `"disabled"` delete propagation**

`"enabled"` is the default of `memory_sync_deletions`, the Python `EnvironmentWorker` option (`memorySyncDeletions` in TypeScript) for self-hosted Claude Managed Agents (beta). Under it, a file removed in the sandbox is deleted from the memory store once a later sync confirms that the file is still gone. Go expresses the same default as `environments.MemorySyncDeletionsEnabled`, the zero value of `MemorySyncDeletions`. `"disabled"` never deletes anything from the store. Uploads and downloads behave identically under either value.